**Can I delete my refusal branch now that fallback is set up?**

*Our chat UI streams Claude's replies. We registered the Anthropic SDK's refusal-fallback middleware, so I figure `stop_reason: "refusal"` can only reach us once the fallback models are used up. Safe to remove the check until then?*

Keep the check. The middleware's job is to send a declined request again to a fallback model, for calls made through `client.beta.messages` or its equivalent in your SDK language. Streaming requests carry no guarantee of that second send. The middleware can return the refusal to your code without resending, and it can do so while a fallback model is still untried. Any code that consumes a stream should therefore still handle `stop_reason: "refusal"` as a possible outcome.